Developers who reach Claude through Microsoft Foundry, Claude Platform on AWS, Amazon Bedrock, Amazon Bedrock (bedrock-runtime), the Claude API, or Claude Models on Google Cloud in its Anthropic managed or Google managed form all find the same stable status for how earlier reasoning is retained, counted and cached. ZDR (zero data retention) eligibility applies, subject to restrictions for Covered Models. The name for this area of Claude Platform is thinking context and caching.